A project's instructions in Claude Code Projects are given to every new thread, the separate session that Claude starts for a task. Because each thread begins with them, a rule written once, such as which branch to target, reaches all the threads. Projects is offered in public beta on the Pro, Max, Ultra, Team, and Enterprise plans.